**Our SSH logs show a pile of logins from Claude Desktop users, plus repeated `no more sessions` lines. The host has `MaxSessions 1`. Is something broken?**

Both are expected when `sshd_config` allows one session per connection. In a Claude Desktop SSH remote session on that host, a device signs in at least twice whenever it connects or reconnects. Count on at least one additional sign-in for every terminal tab, and at least one more for every session where the user runs commands that start with `!`.

The `no more sessions` line is written to the SSH server's log when a macOS or Linux device detects the limit. It can show up again later, and it requires no action from you.